After testing a shorter prompt for her travel-itinerary planner, a developer saved the results in a folder called `short-prompt` beside the baseline. She rebuilt the eval report, saw no error, and found the header reading "1 variant". Her experiment appeared nowhere.

The cause is the folder's name. The full report viewer in the claude-api skill's `/claude-api build-eval` workflow recognizes variant directories, each holding one version's results, only when they are named `baseline` or `v<N>`. Any other name is silently skipped.

She renames the directory to fit the pattern, for instance `v1`, and rebuilds by running `build-report.mjs` with Node against `.claude/hillclimb/<flow>/`, where `<flow>` names the eval. The header should then count both variants. Because the skip is silent, comparing that count with the expected number is part of checking a report before handover.